**Q: Okay, I have my Foundry client built in TypeScript. How do I actually send Claude a message and see the answer? And does that code change if we switch to Entra sign-in later?**

Call `client.messages.create` on the `AnthropicFoundry` client from `@anthropic-ai/foundry-sdk`, then read the reply from `message.content`:

```ts
const message = await client.messages.create({
  model: 'claude-sonnet-5-6',
  max_tokens: 1024,
  messages: [{ role: 'user', content: 'Hello, Claude!' }],
});

console.log(message.content);
```

This request goes to the model `claude-sonnet-5-6` via Microsoft Azure AI Foundry. The call is identical under API key authentication and under Azure AD (Microsoft Entra) authentication. Switching affects how you construct the client, where `azureADTokenProvider` takes the place of `apiKey`, and leaves the `messages.create` call as it is.